Authentication with `UNLEASH-INSTANCEID` marks the legacy, Unleash-compatible API that a codebase leaves behind when it is migrated by the `migrate-gitlab-flags` skill to an Unleash v8 server. According to the description of that skill, which belongs to the Unleash Feature Flags plugin for Claude Code, the API in question is GitLab Feature Flags.